A client or intermediary that wants to retry or cache a check on a running MCP task needs a call with no side effects. The Tasks Extension of the Model Context Protocol, as designed in SEP-2663 (created 2026-04-27, now Final and kept as a historical record rather than the current specification), provides one by separating reading from writing. The replay-safe, idempotent read is `tasks/get`. Write semantics, together with their period of eventual consistency, belong to a second method named `tasks/update`.